# Worked example: one Zoom token refresh, done wrong and done right

This example follows the OAuth token lifecycle guide in the partner-built Zoom plugin from Anthropic's knowledge-work-plugins GitHub repository. A user's stored access token, which authenticates API requests, is `abc123`. The stored refresh token, which obtains new access tokens, is `xyz789`.

The guide recommends starting a refresh while 5 minutes remain, since it regards waiting for a 401 error as too late:

```javascript
if (expiresIn < 300000) {
  await refreshToken();
}
```

Zoom answers the refresh with access token `def456` and refresh token `uvw012`. Refresh tokens rotate, so `xyz789` is now invalid. Suppose the app runs this code, which the guide marks as wrong:

```javascript
const { access_token } = await refresh();
await saveTokens({ access_token }); // Refresh token not saved!
```

The database still holds `xyz789`. At the next refresh the app sends that rotated token and receives error 4735, "Invalid refresh token", which means the refresh token expired or was rotated. The user must then re-authorize.

To debug a 4735 failure, the guide suggests two checks: whether the database saves the new refresh token, and whether the code updates both `access_token` and `refresh_token`. The corrected version passes both:

```javascript
const { access_token, refresh_token } = await refresh();
await saveTokens({ access_token, refresh_token });
```

One more rule governs the write itself. Tokens should be encrypted before they reach the database rather than stored in plain text:

```javascript
const encrypted = encrypt(access_token, CIPHER_KEY);
await db.query('UPDATE users SET token = ? WHERE id = ?', [encrypted, userId]);
```